**Grant revocation in the MCP Inspector: which metadata it uses**

Grant revocation (RFC 7009) in the MCP Inspector relies on the authorization-server metadata that the OAuth flow stored, and that includes metadata obtained through discovery. The Inspector applies one condition before revoking: the revocation endpoint must be shown to belong to the issuer, the authorization server that minted the grant. Where that link cannot be shown, the grant is not revoked.